At an engineering-survey firm on Claude Enterprise (claude.ai), a developer has automated invitations and now wonders whether team groupings, spending caps and usage figures can go into the same internal tool. The Admin API offers Enterprise organizations more than members, invites and organization info.

- **Usage figures:** the Usage and Cost Analytics API, in beta, takes a key with the `read:analytics` scope.
- **Enterprise-only:** groups, custom-role reads, Claude Academy enrollments, the Spend Limits API and the Plugins API.
- **Enterprise-only and in beta:** the Claude Tag API, the project tag endpoints and the Claude Code Managed Settings API.
- **Shared with Claude Console organizations:** the IP allowlist endpoints, in beta.

For this tool, that means the groups endpoints, the Spend Limits API and the analytics API. Enterprise organizations authenticate to the Admin API with an Enterprise Admin API key created in claude.ai.